An extra sign-in prompt after Claude for Government release 2026.12.02.1 was expected for people who held an older browser session, and it happened only one time. Tenant administrators who had been switched to a different organization also had to pick it again once. Both effects came from the release's change to browser sign-in for the Admin Console and account pages.